On Claude Managed Agents, `max_content_tokens` is accepted by the `web_fetch` entry of the agent toolset. It is the web fetch parameter that limits the amount of fetched content included in the context, truncating whatever exceeds the limit. The limit is approximate and applies to text, not to binary content such as PDFs. Web fetch is on by default in the Managed Agents toolset, where `max_uses`, `citations` and `cache_control` are not available.